**`MyBrowser(...)` built for uploads with the Anthropic Python SDK**

`MyBrowser` stands for your own driver class for the beta browser toolset, one that implements `file_upload`. This constructor call prepares it for uploads:

```python
from anthropic.tools.browser import BetaLocalFilePolicy

browser = MyBrowser(
    backend,
    configs={"file_upload": {"enabled": True}},
    confirm=make_confirm(),
    url_policy=url_policy,
    file_policy=BetaLocalFilePolicy(
        upload_roots=["/task/uploads"],
        download_dir="/task/downloads",
        expose_download_paths=False,
    ),
)
```

`make_confirm()` is your function returning the approval callable, which is mandatory once `file_upload` is on. `url_policy` is your function that vets each `navigate` URL. The file policy guards only a browser on the same filesystem as the Python process.